Before writing a scheduled job, a site reliability engineer at a ticket-resale marketplace likes to see one real response in a terminal. The job will eventually load her colleagues' daily Claude Code activity into a warehouse table. Her company uses the Claude Platform, and an organization admin has given her a Console Admin API key, now stored in an environment variable.

The Claude Code Analytics API answers a single cURL request:

```bash
curl "https://api.anthropic.com/v1/organizations/usage_report/claude_code?starting_at=2025-09-08" \
  -H "anthropic-version: 2026-10-21" \
  -H "x-api-key: $ANTHROPIC_ADMIN_KEY"
```

The path is `/v1/organizations/usage_report/claude_code`, and the query string carries a date in `starting_at`. The Console Admin API key travels in the `x-api-key` header, next to the `anthropic-version` header. Once the request works, she can move the same URL and headers into the job.